All four web fetch versions, `web_fetch_20250910`, `web_fetch_20260209`, `web_fetch_20260309` and `web_fetch_20260318`, can be used on one of Microsoft Foundry's two hosting options. There, Claude's tool for retrieving webpages and PDFs is available in the Messages API for all models, with no limit to the basic version. Deployments hosted on Azure do have that limit and accept `web_fetch_20250910` alone. The option that supports the full range, including the latest `web_fetch_20260318`, is Microsoft Foundry (hosted on Anthropic).